**Planning a cheap screening round to weed out weak Claude API configurations before the full eval. What do I need to settle ahead of time?**

That round is the quick first pass of a measured latency search, and two things about it are fixed in advance. One is the subset of tasks it runs on. The other is the margin under the quality bar at which a configuration (a combination of model, effort and thinking) gets dropped. A reasonable example of that margin is the quality noise plus a few points, where the noise comes from running your current setup twice on the same tasks.

Both belong to the decision rule that also names your test for a difference in seconds between configurations. Write all of it down before the first comparison.